**Q: Which part of a deposition outline does the deposition-prep skill put the most care into, and what kind of questions go there?**

The pivot-fact sequence. The deposition-prep skill in Anthropic's claude-for-legal litigation-legal plugin describes it as the series of questions that establishes, or undermines, the fact the case turns on, and treats it as the most carefully constructed part of the outline.

Question form there follows the witness's posture, identified earlier in Step 1a of the workflow. An adverse witness gets tight, closed, leading questions. A friendly witness gets controlled open questions, and a neutral witness gets a mix. The skill's instruction to Claude on this point is "Don't default to one pattern."